A partial clone, made with `git clone --filter`, is handled differently from a full clone when Claude Code's `claude --cloud` uploads a local repository for a cloud session. On macOS, Linux, and WSL it uploads as a snapshot of its working tree without history, as long as the clone holds every tracked file locally. A full clone's bundle, by contrast, includes repository history across all branches.